**We're on GKE, though our cluster was set up without Dataplane V2. The name `fqdnGke` suggests any GKE cluster qualifies. Does ours?**

It doesn't qualify. `fqdnGke` is the egress mode of the `cma-sandboxes` Helm chart (Claude Managed Agents, beta) that limits sandbox connections to port 443 on a list of hosts, and it requires GKE together with Dataplane V2.

GKE without Dataplane V2 is in the same position as Amazon EKS and other clusters: the default mode is the only one. In that mode, a sandbox can reach the public IPv4 internet, while the chart's network policies block private address ranges, the cloud metadata server, and the addresses in `egress.clusterCIDRs`.